**When zero gets dropped from a request**

A marathon registration site has a small Python helper that omits any query value that is falsy. Proof requests succeed for most Access Transparency events, but the one at position 0 comes back as `400`.

The helper is discarding a valid value. The inclusion endpoint of the transparency log (beta, Compliance API), `GET /v1/compliance/transparency_log/inclusion`, proves that an event is in the log and accepts two parameters. `leaf_index` is a required integer giving the event's position, and it must be zero or greater. `organization_id` is an optional string. A request whose `leaf_index` is absent, or is anything but a non-negative integer, gets `400`.

Testing for `None` keeps the zero and still leaves out the optional parameter:

```python
params = {"leaf_index": 0, "organization_id": None}
params = {k: v for k, v in params.items() if v is not None}
```